# Code review: a hand-written memory handler

A developer submitted this Python draft for Claude's memory tool, which lets Claude keep files under `/memories` while the application runs each operation.

```python
tools = [{"type": "memory_20250818", "name": "notes"}]

store = {}

def handle(tool_input):
    if tool_input["command"] == "view":
        return store[tool_input["path"]]
```

**The tool name is wrong.** The entry must be `{"type": "memory_20250818", "name": "memory"}`. Leaving out an input schema was correct, as an Anthropic-provided tool takes none from the developer.

**Dispatching on `command` is right.** Claude's reply ends in a `tool_use` block, and the `command` field in its `input` names the operation. What remains is the rest of the loop: wrap the handler's output in a `tool_result` block and send the conversation back to Claude.

**Only one command is handled.** A client-side implementation has to cover every memory command, which includes `create`, `str_replace` and `insert` as well as `view`. The wording of the results is flexible. The published behaviors and return strings are recommendations, and Claude reads any text that the result carries.

**No path check exists.** Enabling memory consists of adding the tool entry and implementing the handler, and that handler must reject anything outside `/memories`. The draft uses the supplied path unchecked.

**The store is for demonstration.** A dictionary resembles the in-memory stores in the Go, PHP and Ruby SDK examples, which also skip path validation. Go and Ruby have no memory helper and run the loop directly, and PHP passes a closure to its generic `BetaRunnableTool`. Production code swaps in its own storage and adds the validation.